To check whether a Claude Tag Google Cloud connection acts as a service account, look at the **Google Cloud** chip shown with the provider below the connection's name, since the chip includes the service account when there is one. That name sits in the **Role** column, followed by **Access bundle**, **Allowed hosts**, **Added**, and **Actions**, the last of which holds **Remove**. All of these columns belong to the **Cloud roles** table in the admin settings.